A developer at a publishing startup asks Claude for book-length study guides. The text keeps hitting its length limit mid-sentence, and her workaround, asking again from scratch, produces a different guide each time.

Resumable Messages, a beta feature of the Claude API, fit this problem. One assistant turn can span several requests: the API can pause the turn and return a resumption token, and the client sends the complete blocks back with that token so Claude continues where it stopped.

The feature requires a beta header. Such headers open up experimental features and new model capabilities before they join the standard API. Her request carries this one:

```
anthropic-beta: resumption-2026-10-08
```

The request also includes a user message and `resumption` of type `enabled`. On the Claude API, Claude Opus 4.8 and Claude 5 and later models support the feature.